An internal-tools developer supports forty colleagues. Some use Claude Code in a terminal, some in the Desktop app, and some in the VS Code extension. She wants to ship one add-on whose display reaches everyone.

She is building a mod, a Claude Code plugin whose `ui.render` hook draws at named places called render sites. These sites work in the terminal, the Desktop app, and the VS Code extension:

- `Pane`, a region the mod opens with `$.ui.open`
- `AbovePrompt`, the band directly above the prompt input
- `AskUserQuestion`, the dialog Claude opens to ask a question, which a hook can add to but can't replace
- `Spinner`, the line that animates while Claude works
- `UserMessage` and `AssistantMessage`, messages in the transcript
- The tool call sites: `ToolUse`, `ToolResult`, and `ToolGroup`

Before relying on any other site, she checks where it's raised. Inside the hook, `e.surface` tells her which app is drawing.